**Q: Can Claude Tag just act as our project's default Compute Engine service account? It already exists.**

The default Compute Engine and App Engine service accounts can't be used. When you connect a Google Cloud identity for Claude Tag, Claude's console accepts only service account addresses of the form `<name>@<project>.iam.gserviceaccount.com`, for example `claude@my-project.iam.gserviceaccount.com`.

Create a dedicated service account instead. It can live in any project. Grant it the roles Claude needs for its work, and withhold every permission to mint further credentials or create keys. Also keep away permissions that let Claude run its own code as a service account, such as `iam.serviceAccounts.actAs`, since that code could obtain a Google credential that works outside Claude.